Weakening the requirement that marketing claims be substantiated would defeat `/marketing-claims-review`, since that requirement is the reason the skill exists. Three markers in Anthropic's Product Counsel plugin are protected too: `[verify]` tags on cited regulations, source attribution tags and the `[review]` flag are described as load-bearing and are not to be removed. Claude is told to flag this kind of guardrail degradation by the `/product-legal:customize` skill in the anthropics/claude-for-legal repository.